Aisha inherited the device profiles for an architecture practice that runs Claude Desktop on a third-party (3P) deployment. One line, left by her predecessor, appears to force Claude's tools into a virtual machine, and she is about to copy it into a new profile:

```json
{ "requireCoworkFullVmSandbox": true }
```

She should delete it instead. `requireCoworkFullVmSandbox` ("Require full VM sandbox", boolean, default false, since version 1.2581.0) is deprecated. Its description says that it runs tools inside an isolated VM instead of the host, with stronger isolation, slower file access and no host-process tools. On third-party deployments, however, Claude Desktop no longer reads the key and ignores whatever value is set, so `true` changes nothing.

Removing it from the configuration keeps the profile from suggesting a control that isn't in effect. The key is not available in the Admin Console either.